An on-call engineer chats with an incident-helper agent late at night. It was about to run a command, then went quiet. Twenty minutes pass, her follow-up questions get nowhere, and she assumes some timeout will eventually clear the jam.

Waiting won't help. In Claude Managed Agents, a tool call whose event has an `evaluated_permission` of `ask` is paused until the client application confirms it. The pause is indefinite: the call stays put until a `user.tool_confirmation` event is sent. Without async tools, the paused call also blocks new messages, which accounts for her unanswered questions.

To diagnose it, look through the session's events for a tool-use event marked `ask` that was never answered, then send `user.tool_confirmation` for it. The lasting fix belongs in the chat client, which should answer every such event when it arrives.